A wedding photographer finds her portfolio shots reposted on a competitor's page and wants the host to remove them. A friend tells her the removal request includes a sworn line, and she wants to know what the law asks her to swear.

The takedown skill in the ip-legal plugin of Anthropic's `anthropics/claude-for-legal` repository covers this in its send mode, which drafts a DMCA takedown notice under US federal law. It explains that 17 U.S.C. §512(c)(3)(A)(vi) requires "a statement that the information in the notification is accurate, and under penalty of perjury, that the complaining party is authorized to act on behalf of the owner of an exclusive right that is allegedly infringed."

The skill calls this the perjury statement. It is one of six elements her notice must contain, and the notice the skill produces is a draft for attorney review.